**Comparing four Caylent Accelerate database migrations**

Caylent is a cloud consultancy that works on Amazon Web Services, and Caylent Accelerate is its agentic delivery system, built on the Claude Agent SDK. Anthropic's case study on Caylent reports results from four customer database migrations besides the flagship Arborgold engagement. The customers are identified only by type.

| Customer | Reduction in migration time | Other reported result |
|---|---|---|
| Software asset management company | 82% | $202,000 in savings |
| Data services firm | 75.7% | 2,374 engineering hours saved |
| Healthcare IT provider | 73% | None reported |
| Global enterprise SaaS company | 58% | $600,000 in annual licensing eliminated |

The software asset management engagement comes with the most detail. It covered 257 Oracle objects that had been scoped at roughly 1,486 hours, and Accelerate finished in about 268 hours. Caylent's team drew a general point from this smaller job: "The economics hold whether the migration is large or small."

The four results are measured in different ways, so the percentage column does not rank the whole benefit. The global enterprise SaaS company had the lowest speed gain of the group at 58%, yet it also removed a recurring cost of $600,000 a year in licensing. The data services firm's benefit is given in labor, as 2,374 engineering hours, while the asset management company's is given as a dollar saving of $202,000. For the healthcare IT provider, the case study gives only the speed figure of 73%.